**Should the old fragment be prepended to the new text?**

No. Suppose the first response broke off at "An ind" and a later request completed the text block. Concatenating the fragment with the finished block would duplicate the opening, because the finished block already begins with it. Once a block completes, all of its output from every request is delivered together, and clients never merge pieces of a block themselves. That complete version is found in the `content` field of the resuming response in Resumable Messages (beta header `resumption-2026-10-08`, Claude API).